A 400 error can come back from the Claude API in place of a reply when an app alters a conversation in progress. This happens on some models, including Claude Opus 5.6. The trigger is a change to an earlier message, to the system prompt, or to the tools (functions that Claude can use). After such a change, Claude's saved thinking no longer matches the conversation.